Data retention was the test Anthropic offered for choosing a successor after the deprecation announced on November 23, 2026. A team moving its Claude API traffic off Claude Opus 4.5 first checks whether its organization can meet the data retention requirement attached to Claude Opus 5.6. If it can, the target is the default, `claude-opus-5-6`. If it can't, the team was told to use `claude-opus-5-5`, which is Claude Opus 5.5.